**No wrapper script needed for a published tool**

Marco maintains an open-source project and was about to write a small wrapper file whose only job was to install a formatter and call it, so that an agent could format contributions.

In an Agent Skill, that wrapper is unnecessary. When an existing package already does the job, the skill's `SKILL.md` instructions can name it as a one-off command, and the skill needs no `scripts/` directory. Many ecosystems offer a tool that resolves dependencies automatically at runtime:

- Python: `uvx` or `pipx`
- npm and Node.js: `npx`
- Bun: `bunx`
- Deno: `deno run`
- Go: `go run`

Marco's project is Python, so he deletes the wrapper and puts one line in `SKILL.md`:

```bash
uvx black@24.10.0 .
```

A JavaScript maintainer would write something like `npx eslint@9 --fix .` instead.